Anthropic's guide "Building Effective AI Agents" cites a retail bank where AI agents transformed credit risk memo creation. The task used to take relationship managers weeks of manually reviewing ten different data sources. With the agents, the guide reported, the work delivered 20 to 60 percent productivity gains and credit turnaround time was cut by 30 percent.